Sometimes a launch review uncovers an issue too large for a single line item, and product counsel needs a separate document on what might go wrong, its likelihood, its severity and its mitigations. Anthropic's `claude-for-legal` repository on GitHub covers this case with a skill that examines a single feature or product area in depth and writes a standalone assessment for a lawyer to review. That skill is feature-risk-assessment, and it ships inside the Product Counsel plugin, whose directory name is `product-legal`.